# Briefing: what prospect-intake leaves to the advisor

**Subject.** The prospect-intake skill in Anthropic's Claude for Financial Advisors plugin prepares a Prospect Summary, an internal Analyst Handoff and a What-to-Expect Memo from a prospect's account files. Several of its closing actions wait on the advisor. The skill puts it this way: "Claude drafts, the advisor decides."

**CRM records.** The person isn't yet a client, so the skill bars Claude from attaching to, creating or modifying any record in the firm's CRM until the advisor explicitly says yes. Editing a field on an existing contact falls under the same bar.

**Email.** Step 6 is optional. With email connected, Claude is to offer to send the memo in its compliance-reviewed form, show the complete subject and body first, and send only on explicit approval. Automatic sending is ruled out, and so is sending the pre-compliance draft. If there is no email connection, or the advisor prefers to send the memo, Claude returns `what-to-expect-compliance-redraft.md`.

**File formats.** Claude asks whether the two prospect-facing pieces should be converted to .docx or .pdf and makes neither unless the advisor requests it. Markdown is acceptable for the Analyst Handoff either way.

**Which version moves.** The /compliance review writes a redraft of each prospect-facing document. After that step, the files Claude hands back, lists for attaching or offers to send as those documents are `prospect-summary-compliance-redraft.md` and `what-to-expect-compliance-redraft.md`, never the original drafts. When Claude shows a list of files, it has to say which one goes to the prospect. The stated risk is that an original and a redraft sitting side by side without labels is how the unreviewed draft gets sent by mistake.